Some backends would rather be called than keep a connection open. If your server should hear about changes to Claude Managed Agents resources without holding an SSE (server-sent events) stream and without repeatedly polling, have Anthropic POST to your HTTPS endpoint when a resource changes state. The feature that does this is Managed Agents webhooks. Expect only an event type and resource IDs in the body; the current state is not included, so retrieving the resource remains your handler's job.